Finding out which MCP (Model Context Protocol) tool was used in a Claude API beta Messages response, on which server and with what input, comes down to reading one kind of content block. The tool's name is in `name`, the server is in `server_name`, the input is a map in `input`, and the block has its own `id` string. Blocks with this shape have the type `mcp_tool_use`.